**How Outcomes and Webhooks Work Together in Claude Managed Agents**

Outcomes and webhooks are two of the four Claude Managed Agents features that Anthropic introduced at its Code w/ Claude developer conference in San Francisco in 2026. The other two were dreaming and multiagent orchestration. All four belong to the Claude Platform, were aimed at teams building and deploying cloud-hosted agents at scale, and were described as available to all developers in Anthropic's May 12, 2026 recap. Used together, outcomes and webhooks follow this sequence:

1. **Write a rubric.** The developer defines what a good output looks like. This step comes first, because webhook notification is described as following a defined outcome.
2. **Let the agent run.** Once the outcome is in place, the agent can be left to work on the task.
3. **A separate grader judges the result.** The grader evaluates each result in a context window of its own.
4. **The agent revises.** A result that falls short is sent back, and the agent keeps revising until the work meets the bar.
5. **A webhook arrives.** When the agent is done, the developer is notified by webhook.

Anthropic attached one measurement to the outcomes feature. On its internal benchmarks, outcomes lifted task success by up to 10 points on the hardest problems. The figure is Anthropic's own, and "up to" marks it as the top of the reported gains on those problems.